`alias = "admin"` marks a second `provider "anthropic"` block, which lets one Terraform configuration manage both organization and Managed Agents resources on the Claude API when the workspace already exists. In the beta `anthropics/anthropic` provider, the aliased block sets `organization_id` and a `profile` that names the organization-level profile:

```hcl
variable "organization_id" {
  type = string
}

provider "anthropic" {
  organization_id = var.organization_id
}

provider "anthropic" {
  alias           = "admin"
  organization_id = var.organization_id
  profile         = "admin"
}
```

Each organization resource and data source then sets `provider = anthropic.admin`.